**Grouping Claude models by family without parsing IDs**

To put Claude Opus 4.5 and Claude Opus 4.6 in the same group, an application should not inspect the text of each model's `id`. The Claude Models API states the grouping directly, giving both models the value `opus`. The other values are `haiku`, `sonnet`, `fable` and `mythos`. Grouping code has to handle `null`, used for a model outside every line, and to expect that further values may be added. The field holding this value in `GET /v1/models` results is `line`.